Grace operates a Claude apps gateway in a data center outside Google Cloud, so it is not on GKE, Cloud Run or GCE. It sends model requests to Google Cloud's Agent Platform through a `vertex` upstream in `gateway.yaml`, and she is tired of looking after a service account key file.

Workload Identity Federation is the other route for such hosts:

1. Set up Workload Identity Federation in Google Cloud.
2. Create a credential configuration file with `gcloud iam workload-identity-pools create-cred-config`.
3. Put that file on the gateway and set `GOOGLE_APPLICATION_CREDENTIALS` to its path.
4. Leave the upstream's `auth` block empty.

```yaml
upstreams:
  - provider: vertex
    region: us-east5
    project_id: example-prod
    auth: {}
```

One duty may remain. If Grace picks a token file as the credential source, she has to refresh that file before the token inside it expires.